After years of teaching high school chemistry, Dana is learning to program and wants to build a study helper for her students. She opened the Claude Cookbooks, Anthropic's repository of code and guides for building with Claude, but she has never worked with the Claude API and the recipes feel like a step ahead of her. The README of the Claude Cookbooks has advice for exactly this case: developers who are new to the Claude API should start with the Claude API Fundamentals course, which it recommends as a way to get a solid foundation. The course lives in a different GitHub repository, anthropics/courses, inside the folder `anthropic_api_fundamentals`. Its address is https://github.com/anthropics/courses/tree/master/anthropic_api_fundamentals. Dana can work through that course first and return to the cookbook recipes afterward.